A developer studying how three worksheet versions stay in step wants to know what stops the wording of a question from drifting between them. In the ELA worksheets of the `k12-lesson-differentiation` skill (anthropics/k12-teacher-skills), each task is stored once in shared content and pulled one at a time with a block like this, where N is the task number:

```json
{"type": "from_shared", "key": "tN", "label": "N"}
```

A workspace block follows it. Task text is thus identical on all three tiers and is never re-typed. Answer boxes are not added for tasks, because writing space after each task is automatic. Vocabulary arrives through `from_shared: vocabulary`, and the renderer formats the term–meaning pairs itself, so a pipe-character table is never typed into a `text` field. Tier-only add-ons, such as the Above tier's "Go further" extension, get their own headed sections.